The attribution line of `prefix_diff.py` names the site of an edit and the first changed character when two consecutive Claude API requests mismatch. The script supports migration to preserved thinking, the check on models such as Claude Fable 5.2 under which editing earlier content invalidates later thinking blocks. Attribution covers system prompts, tool descriptions, removed content blocks and removed messages:

```text
system[0] changed at char 53: "... Be concise." -> "... Be concise. Current time: 2026-09-02T15:04:05Z."
tools: lookup_order description changed at char 23: "...order by id." -> "...order by id. Today is 2026-09-02."
messages[2] (user) content[1] (text) removed: {"text":"<reminder>Answer in one sentenc...
messages[1..2] removed (assistant, user)
```